**The fast decision tree in the Zoom Scribe runbook**

The fast decision tree in the Scribe runbook of the partner-built Zoom plugin for Claude maps symptoms to causes. A schema error from fast mode means the request body or config fields are wrong. A `413 Request Entity Too Large` that fast mode returns before the app logs anything comes from a reverse proxy limit, not from Scribe. When transcripts are missing for some files, the runbook says to inspect `/jobs/{jobId}/files` before re-submitting the whole batch.